**Q: I assumed that once an MCP App's interface is on screen, any tool call it starts just runs and the host can't step in. Is that how it works?**

That assumption is mistaken. SEP-1865, the MCP Apps proposal created on 2025-11-21 and now Final, includes user consent as a security mitigation: a host can require explicit approval for tool calls that the UI initiates. The wording is "can," so demanding approval is an option available to the host. It is one of four mitigations proposed for interactive UI from potentially untrusted MCP servers, along with sandboxed iframes, predeclared templates and loggable JSON-RPC messages. The SEP is a historical record, and the current specification has the authoritative requirements.